Sometimes every remaining failure behavior in a Claude app's eval costs too little score to rise above the noise floor. Padding a change until it seems big enough is the wrong response. Sort the leftover failures into categories instead, and propose adding cases or running more repetitions per case, the two things that bring the floor down. In the hill-climbing loop, this condition is treated as a stall.